On Bedrock and Vertex, two configuration mismatches now produce a warning: region settings that don't fit the chosen model, and model settings of which only some carry `[1m]`. On the same two providers, pinning a version with a setting like `ANTHROPIC_DEFAULT_OPUS_MODEL` still leaves older versions showing in `/model`, and `modelPicker` is the way to define a custom list. These changes belong to Claude Code 2.1.345.